**AWS signed a JWT for me. Does it go in an `Authorization` header to get a Claude API token?**

*Raw HTTP, no SDK.*

It goes in the request body. For Workload Identity Federation, POST JSON to `https://api.anthropic.com/v1/oauth/token` with `content-type: application/json`, and put the AWS-signed JSON Web Token in the `assertion` field:

```json
{
  "grant_type": "urn:ietf:params:oauth:grant-type:jwt-bearer",
  "assertion": "<the AWS-signed JWT>",
  "federation_rule_id": "fdrl_...",
  "organization_id": "00000000-0000-0000-0000-000000000000",
  "service_account_id": "svac_...",
  "workspace_id": "wrkspc_..."
}
```

Replace the four IDs with those of your federation rule, organization, service account and workspace. When the exchange succeeds, the response contains two values to read. One is `access_token`, a string that begins with `sk-ant-oat01-`. The other is `expires_in`, which is counted in seconds.